**Invalid-value reports in place of deprecation notices (Claude Desktop)**

An ordinary invalid-value report, where a deprecation notice used to appear, was the behavior that Claude Desktop v2.37337.1 introduced on 2026-10-13 for five outdated spellings in managed configuration. Acceptance of them had already ended on October 7, 2026. The five were the `orgPluginSettings` record form, the older entry forms of `managedMcpServers`, `ask-session`, `inferenceGatewayAuthScheme: "auto"`, and header maps given as a string or a list.